The Claude Code extension is the recommended way to use Claude Code in VS Code. It adds a chat panel next to your files, where Claude can read, create, and edit project files and run commands. Using it requires VS Code 1.94.0 or later. Its identifier, as it appears in the install link, is `anthropic.claude-code`.